**Q: Which departments do companies actually pick for their first AI pilots? Any named examples?**

Five functional areas appear in Anthropic's Enterprise AI Transformation Guide: engineering, legal, marketing, finance and customer support. The guide calls them key and popular areas, and says teams at Rakuten, Intuit, Thomson Reuters and Amazon have chosen them as pilot projects when mapping high-impact use cases. It names those four companies together rather than matching each company to a particular function. Anthropic offers the list as something to consider while setting an AI strategy, and notes that the opportunity in each function depends on a company's current pain points and its potential for sustained improvement.